**Q: A teacher gave a standard code, but `find_standard_statement` came back empty. What now?**

The likely cause, according to Anthropic's `k12-lesson-differentiation` skill, is that the code's format doesn't match the format used in the Learning Commons Knowledge Graph. The skill's remedy is to fall back to a keyword search with the same tool:

```
find_standard_statement(keywords=["<word or phrase>", "<word or phrase>", …], academicSubject="<subject>")
```

Keyword results come back carrying real `code` values, and those values show how the graph formats its codes. With the correct format known, the code search can be retried as `find_standard_statement(code=<code>, academicSubject="<subject>")`.